Yuki, a clinical reviewer, has been pasting the same long set of instructions into Claude.ai every time she starts on a prior authorization packet. She has now downloaded a ready-made package for this work, adjusted it to her routine, and needs to get it into her own Claude account.

The package is the Prior Auth Review sample skill, distributed as the ZIP file for prior-auth-review-skill. As an individual Claude user, Yuki opens skills in Claude and selects Add. She then chooses the upload option and selects the skill zip file. If skills or Add are not visible, she searches Settings for "Code execution" and makes sure it is on; on a Team or Enterprise plan, she would contact her team admin. Reading the skill's README.md file comes before first use, and the initial checks the skill performs are for her to verify.